The Era Context plugin, which the Claude marketplace lists for managing personal finances using Claude, includes a billing group of three tools:

```
billing__get_current_plan
billing__list_plans
billing__upgrade
```

Their names refer to getting the current plan, listing plans and upgrading. Billing is one of six prefixes used in the plugin's tool names, alongside accounts, connections, insights, knowledge and transactions.